Setting up many communities, teams and function groups at once, or bringing in a new member by email invitation and assigning that person to communities and function groups, can be done from a conversation with Claude. A user can likewise ask to see which organisations they belong to and how those are structured. Among the available tools are `invite_user`, `create_organisation_structure`, `get_organisation_structure` and `list_my_organisations`, all part of the Oneteam connector, which links Claude to Oneteam's Employee Experience Platform.